In a collaborative fiction editor, text streams onto the page as Claude writes it. One evening the first model produced a few paragraphs, was declined partway through, and a second model took over. The developer's code saves every content block and replays all of them on the writer's next prompt.

That replay needs a special case. The editor uses server-side fallback, the Claude Messages API beta in which a request refused by a safety classifier runs again on another model inside the same call. The general rule for the next turn is to return the assistant turn with its `fallback` block, the marker of the handover, still in place. When the first model wrote part of a streamed response, however, certain blocks must be left out. Anthropic's server-side fallback responses reference lists them under "Send the turn back". The beta header and `fallbacks` stay on the follow-up request.